Every time Dele edits the prompt behind his support-ticket summarizer, he tries three tickets by hand, skims the results and ships. Twice now a change that looked better has drawn complaints. He wants a repeatable way to measure a prompt.

The topic he needs is evaluation, often shortened to "eval". The Claude Academy course "Claude with Google Cloud's Vertex AI" devotes its "Prompt evaluation" module to it. After an introductory lesson of the same name, Dele would study a typical eval workflow, then generating test datasets, then running the eval. Two lessons on scoring follow: model based grading and code based grading. The module finishes with "Quiz on prompt evaluation", which takes 3 minutes and is quiz 2 of the course's 9.